Maksym has moved his fishing tackle business to a new Horoshop (Хорошоп) store, and his chat with Claude now shows an error message about the connection. He can't tell whether the plugin is switched on, whether a shop is linked at all, or how to swap the old link for a new one.

The plugin he uses, Store Manager for Horoshop by MakeBox, includes a skill named connect-horoshop for these questions. According to the Claude marketplace listing, the skill checks that Store Manager for Horoshop by MakeBox is active and that the store is connected. It also explains how to add or replace the store connection and what a connector error means. The plugin's connector is named Makebox Horoshop, and it connects to ua.makebox.ai.